Seven feature flags, one for each place Claude can be reached, guard the "remember my terminology" option in a translation-glossary tool. The developer added them in case saved notes worked on some hosts and models but not others, and the settings screen has become hard to maintain.

Support for the Claude memory tool gives no reason for those flags. The tool lets Claude keep files under `/memories` between sessions, with the application running each file operation on its own storage. A single support entry describes it everywhere: Messages API, Available, all models. That entry covers the Claude API, Amazon Bedrock, Amazon Bedrock (bedrock-runtime), Claude Platform on AWS, Claude Models on Google Cloud in both Anthropic managed and Google managed forms, and Microsoft Foundry. The tool is stable on each of them, so the glossary option can be offered on all seven platforms.